Ten to 20 hours a week freed for higher-impact work is the figure attached to one Anthropic employee's use of Claude in finance. The employee, Alice Fong of the corporate finance and strategy team, relies on Claude to keep one coherent financial narrative in place for the CFO and the board. Her account appeared on May 22, 2026, in an Anthropic article titled "How Anthropic's finance team uses Claude to shape the narrative behind the numbers."